**Why did sessions hang in the queue after I bounced the orchestrator?**

*We redeployed our Claude Code orchestrator with no special flags, and a few sessions just sat there for a couple of minutes before picking up.*

Without `--shutdown-drain-sec`, sending `SIGTERM` or `SIGINT` to the orchestrator of a Claude Code self-hosted environment (public beta, Team and Enterprise plans) gives each running `spawn-runner` hook `SIGTERM` immediately. Anthropic isn't told that the hook was stopped. A session whose runner didn't get started can then sit in the queue until Anthropic re-requests it, which happens once `--expected-spawn-seconds` has passed. The default is 120 seconds, which fits your delay.

Start the orchestrator with `--shutdown-drain-sec`, available in Claude Code v2.1.299 or later, so running hooks get time to finish on `SIGTERM`.